Publishing is a setting in Claude's Organization settings > Plugins & skills. When it is set to Requires review, an Owner approves a skill before everyone in the organization gets it. Anthropic's guidance for nonprofits on Team and Enterprise plans lists this among the few settings that enforce an AI use policy, and tells the admin to check that Requires review is the selected value.